# Questions about checking an Agent Proxy VM behind a corporate egress proxy

These answers apply to Claude Code's self-hosted Agent Proxy on a VM whose outbound traffic passes through a corporate egress proxy.

**The unit already sets `HTTPS_PROXY`. Is there more to do for `doctor`?**

Yes. If the unit (the proxy's systemd service file) sets `HTTPS_PROXY` or `NO_PROXY`, also set matching values under `env` in `~/.claude/settings.json` of the proxy's account. `claude self-hosted-agent-proxy doctor` reads that file.

```json
{
  "env": {
    "HTTPS_PROXY": "<same value as in the unit>",
    "NO_PROXY": "<same value as in the unit>"
  }
}
```

**Can I pass the values on the command line instead?**

No. The URL of an egress proxy can include a password. Write the values in your own terminal, keep them off the command line, and make the settings file readable by the proxy's account alone.

**`/readyz` returned 200 just now. Are heartbeats getting through?**

Not necessarily. `curl http://127.0.0.1:8081/readyz` answers 200 after Anthropic accepts a heartbeat from the proxy, and it can continue to answer 200 for as long as 90 seconds once heartbeats begin failing.

**How do I see that session requests are being forwarded?**

Read the proxy's log, which consists of JSON lines on standard error or in the file set by `SELF_HOSTED_AGENT_PROXY_LOG_FILE`. Expect one `agent_proxy_forward_complete` line per request that the proxy reads and finishes forwarding. Relayed GitHub traffic and WebSocket connections to the Anthropic API are the exceptions.